**Two questions for a request rejected after migration**

After a move to a newer Claude model, a rejected Claude API request is worth checking against two questions about thinking. Does it send `budget_tokens` to Claude 4.7 or a later model? That returns a 400 error, so switch to adaptive thinking and set depth with effort. Did the application rewrite past messages, its tools or its system prompt while using a model with preserved thinking? That makes the thinking blocks after the change invalid, which can also end in a 400 error. Keep history append-only and use server-side context management and mid-conversation system messages.